**Q: How did Medgate's developers actually use Claude Code when building features, and how much time did it save?**

OWT, the consulting firm that partnered with the telemedicine provider Medgate, integrated Claude Code into Medgate's development workflows with a focus on core implementation processes. The team used Claude Code to translate detailed healthcare specifications into working features. According to Anthropic's case study, this reduced development time from weeks to days. The same case study also lists a 50-99% reduction in delivery time for some development features. This work took place during a three-month pilot with four teams and approximately 15 engineers.